**Design note: Claude API access for a Cloud Run service and a GKE cluster**

*Goal.* Two workloads, one on Cloud Run and one on Google Kubernetes Engine (GKE), call the Claude API through Workload Identity Federation (WIF).

*Overall flow.* We register the Google issuer with Anthropic and bind each Google service account to an Anthropic service account. At run time, each workload trades its Google identity token for a short-lived Claude API access token.

*Cloud Run.* Google hands identity tokens automatically to a workload with a service account attached, so the Google-side work is a single deployment flag:

```bash
gcloud run deploy my-service \
  --service-account inference-worker@my-project.iam.gserviceaccount.com
```

*GKE, chosen approach.* We use GKE Workload Identity with a bound Google service account and fetch tokens with `format=full`. On GKE, such tokens carry three more claims: `google.compute_engine.project_id`, `google.compute_engine.zone`, and `google.compute_engine.instance_name`. These allow a federation rule, which matches token claims on the Anthropic side, to scope access to one cluster or node pool. The rule's `condition` matcher holds a Common Expression Language (CEL) expression such as:

```text
claims.google.compute_engine.project_id == "my-project"
```

*GKE, alternative considered.* Pods can federate with no binding between Kubernetes and Google service accounts. They would use a projected `serviceAccountToken` volume and the cluster's own OpenID Connect (OIDC) issuer, `https://container.googleapis.com/v1/projects/PROJECT/locations/REGION/clusters/CLUSTER`, following the Kubernetes WIF pattern. We set this aside because the issuer is cluster-specific, whereas the chosen approach lets both workloads share `https://accounts.google.com`.